PR Steward pushes commits to a team's GitHub pull requests, but it is designed not to approve or merge them. Its work covers review feedback, failing checks, and merge conflicts. Teams that turn it on should use branch protection to require the approvals they want before anything merges. PR Steward is an Anthropic agent in public beta on Claude's Team and Enterprise plans.